**Comparison: Cowork projects with and without the project coordinator**

An organization that deploys Claude Desktop with its own model provider can turn on the project coordinator. Several behaviors of a Cowork project depend on that choice. Both cases below assume the organization's own model provider.

**Documents.** With the coordinator, you can comment on a page of a PDF, Word document or PowerPoint presentation that Claude made in a thread: open the file, click the page and describe the change. A Word document opens as text, so select **Layout** before commenting. Without the coordinator, **Files** in a project on your computer shows the pages of Word, Excel and PowerPoint files once Claude's workspace is set up there.

**The project's chat.** Either way, a chat in the project can read files in the project's folders, and a file that Claude read opens beside the chat when selected. The coordinator adds web search, opening web pages and the organization's connectors in the project's own chat, under the same settings as in a task.

**Scheduled tasks.** The project's list always says whether a one-time task's run failed, is still running or waits for you. With the coordinator, it also covers the last run of a repeating task that is on. Removing a project folder cuts off scheduled tasks that Claude set up there, unless it was the task's first folder.

**The memory switch.** Claude can read what it remembers about you inside a project, and your projects' memory outside projects, without changing either from there. This sharing is on for all projects, existing ones too, until you turn off **Use account memory**. The switch is under **Memory** on the project's page, or under **Memory** in the project's settings when the coordinator is on.